During a warehouse system migration, Noor switched off permanent approvals for a month. When she switched them back on, Claude resumed updating stock records without prompting, although she had expected everyone to start from scratch.

Staff had earlier clicked **Allow for all tasks**, which saves an approval on the device for a tool of a plugin's remote MCP (Model Context Protocol) server in Claude Desktop on 3P. Noor's setting, `mcpPersistentAlwaysAllowEnabled` set to `false`, kept Claude from using those approvals but left them in place. Administrator settings don't delete saved approvals, and that includes `"ask"` or `"blocked"` on a tool. Claude uses each saved approval again once the setting is lifted.

For a true reset, users remove their own approvals under **Plugins**, on the plugin's page.